**Q: How many advisor consults should I expect before the advisor's `caching` option is worth enabling?**

Three. For the Claude API's advisor tool (type `advisor_20260301`, in beta), in which an executor model consults a higher-intelligence advisor model mid-generation, enable `caching` only for conversations where you expect three or more advisor calls.

Make the decision per conversation, based on the kind of work involved. Suppose a long coding session is expected to consult the advisor before committing to an approach, again when stuck, and once more before declaring the task done. That meets the threshold, so turn `caching` on. For a short task where you anticipate one or two consults, leave it off.